The router in Anthropic's small-business plugin is the part that understands a plain-English request and picks the right skill. It prefers whatever tools the owner has connected, which its Step 5 rules already state. The plugin's connector neutrality rule (`shared/connector-neutrality.md`) adds a case: when nothing in a category is connected, the router names the category and the fallback, not a vendor to go and buy.